Fetching a Managed Agents thread on Amazon Bedrock (beta, Claude API) takes two identifiers, both passed as strings in the URL path. The first identifies the session that owns the thread, and the second identifies the thread itself. In the Get Session Thread (Amazon Bedrock) endpoint they are named `session_id` and `thread_id`, and they appear in that order, as in `/anthropic/v1/sessions/sesn_011CZkZAtmR3yMPDzynEDxu7/threads/sthr_011CZkZVWa6oJjw1rgXZpnBt`.